To record in claude.ai Security posture that a recommended security control is missing, a person who can attest has two options. If the organization knowingly accepts the risk of the gap, the attestation value is Accepted risk (`accepted_risk`). If the statement is only that the control is absent, the value is Failed (`control_failed`). Neither one claims implementation. Stating that the control has been put in place takes the third value, Completed (`completed`).